A pilot of a Claude for commerce agent can cover a small slice of the backend interface, the layer you write so that the agent reaches your services. Implementing search and product details is sufficient, and the rest can be stubbed. For the shopping agent in this open-source blueprint, the complete interface spans catalog, cart, preferences, order, policy, and fulfillment services, so the pilot leaves much of that integration for later.